Claude's multilingual support, its capacity to process input and generate output in most world languages that use standard Unicode characters, is available on every Claude model. A developer building a multilingual application can therefore choose any model, whether `claude-fable-5-2`, `claude-sonnet-5-6` or an earlier release like `claude-opus-4-6`. Availability does not mean identical quality in every language: performance varies by language and is particularly strong in widely spoken ones, so it is worth testing the languages that the application needs.